**Claude Tag and CRM naming**

Claude Tag matches the stage names and field names used by the CRM connected to a channel. Requests to @Claude should therefore be written with those same names. If the CRM's label for stage 3 is "Proposal", the message should say "Proposal". The same practice applies to fields: refer to each one the way the CRM does.